Olumide pushes a Claude Code policy file to a university lab's machines on Friday. On Monday, students see the sign-in screen complain about the gateway address, and he worries that one typo has voided the whole policy. He had entered only the host name.

The setting involved, `forceLoginGatewayUrl`, gives the `/login` Cloud gateway screen the address to connect to. It is unset by default, and its value is a string holding a full URL, scheme included. A correct entry in `managed-settings.json` looks like this:

```json
{
  "forceLoginGatewayUrl": "https://claude-gateway.example.com"
}
```

His other policies survived. When the value isn't a valid URL, the sign-in screen reports the problem, and Claude Code still applies the rest of the managed settings file.